A game developer wants a character's dialogue to appear on screen piece by piece while it is generated, and she is writing her own handler for what the Claude Messages API sends back. She needs the full list of event kinds so that her dispatcher has a branch for each.

A streaming response from `POST /v1/messages` is made of `RawMessageStreamEvent` events, told apart by their `type` field. There are six types. Three concern the message as a whole: `message_start`, `message_delta` and `message_stop`. Three concern individual content blocks, the pieces such as text or tool use that make up a message: `content_block_start`, `content_block_delta` and `content_block_stop`.

Her Python handler keeps the list in one place:

```python
EVENT_TYPES = {
    "message_start", "message_delta", "message_stop",
    "content_block_start", "content_block_delta", "content_block_stop",
}
```

She then branches on `event["type"]` for every parsed event.